Settings > Capabilities is the place to look before using Claude Skills on a Free, Pro, Max or Ultra plan. Skills are saved approaches to a task that Claude applies when the context matches, and they depend on Code execution and file creation. The user opens that settings page and confirms the option is enabled. Team and Enterprise plans work differently, because an organization Owner controls the setting there.